**A subagent just finished a pile of work in Claude Code and I want to ask what it did. `/btw` only knows the main conversation, doesn't it?**

Not when you have the subagent's transcript open. In Claude Code v2.1.314 or later, running `/btw` from an open subagent transcript makes Claude answer the side question from that transcript in place of the main conversation, so you can ask what the subagent did:

```
/btw what files did this subagent change?
```

A later `/btw` from the same transcript sees only the side questions you asked from that transcript.

Agent teams are the exception. If the transcript you have open belongs to an agent team teammate, Claude answers `/btw` from the main conversation.